Scrolling through a music label's 20,000-track catalog page, an agent built on Claude Sonnet 5.5 stops pointing at named page elements and starts taking pictures and clicking positions. The developer assumes a bug in her browser code.

This is the expected fallback in the browser use tool (`browser_toolset_20260801`). The tool gives Claude two ways to work with a page: through its structure, using element references such as `ref_3`, and through screenshots with viewport coordinates. References are best-effort. Highly dynamic pages might not expose stable ones, and that group includes virtualized lists like this catalog, canvas-rendered interfaces, and pages that re-render on scroll. On such pages Claude Sonnet 5.5, like the other supported models, falls back to screenshots and coordinate clicks. Her executor needs to handle both styles well, and her budget should allow for the screenshots, which are billed as image input.